A repository that builds with Gradle or Maven finds OpenJDK 21 waiting in a `cloud` environment, and one that uses Composer finds PHP 8.3. Cargo projects get the stable Rust toolchain by way of rustup, while Go modules are served by Go 1.27. Builds driven by make, CMake or Ninja have GCC 13 and Clang for C/C++. All of these toolchains are pre-installed, in addition to Python, Node.js and Ruby, in the cloud sandbox of Claude Managed Agents (beta).